**Questions from a team's first week with computer use**

**What does the feature give Claude?**
On the Claude API, computer use lets Claude interact with a desktop environment. Claude sees the desktop through screenshots and acts on it with the mouse and keyboard.

**Does Anthropic supply the desktop?**
No. Computer use is a client-side tool, which means that your application provides the environment and carries out the actions that Claude requests. Anthropic processes the screenshots and action requests in real time. It does not host the environment, and it does not retain the data.

**Can we point it at an engineer's everyday workstation?**
The feature requires a sandboxed computing environment. A dedicated virtual machine or a container with minimal privileges are the typical examples.

**We write Python. Do we parse every action ourselves?**
Begin with the SDK's computer toolset class, available in Python and TypeScript. It parses each action and builds that action's result. The class is in beta, although the toolset it serves, `computer_toolset_20260801`, is generally available.

**Which actions are switched on?**
The computer toolset has 17 member tools, the individual actions that Claude can call, and all 17 are on by default. That includes `zoom`.

**How do we remove one that we don't want to support?**
Add the optional `configs` map to the `tools` entry and disable the member by name. This entry leaves 16 members on:

```json
{"type": "computer_toolset_20260801", "configs": {"zoom": {"enabled": false}}}
```